**Before and after: time savings reported by Prosper Global with Claude**

The Claude customer story on Prosper Global, a global humanitarian organization, reports time savings in two ways. It gives before-and-after figures for individual projects, and it gives aggregate results from a survey of pilot users.

*Individual projects.* Both examples come from the monitoring, evaluation, and learning (MEL) side of the organization.

| Task | Before | With Claude |
|---|---|---|
| Research design | Estimated at roughly 280 person-hours | About 20 person-hours |
| Market dataset analysis for Sudan research | About a week | A day and a half |

The two rows use different units. The research design is counted in person-hours against an estimate, while the Sudan analysis is counted in days. The Sudan work also left something behind: the processing script for the market dataset went into production.

*Aggregate results.* Prosper Global ran a midline survey during its pilot, covering 42 users in 13 teams.

| Measure | Result |
|---|---|
| Users reporting faster workflows | 98% |
| Average time reduction across tracked tasks | 88% |
| Hours saved in a single month across 29 tracked tasks | More than 540 |

These three measures answer separate questions. The 98% figure is a share of people. The 88% figure is an average over tracked tasks. The total of more than 540 hours applies to one month and to 29 tracked tasks.